When law, regulation or legal process requires a party to reveal information it received under an NDA, the agreement should give it the right to do so, with notice to the disclosing party where that notice is legally permitted. Anthropic's triage-nda skill, an NDA pre-screening skill in the Legal plugin of the anthropics/knowledge-work-plugins repository, calls this the legal compulsion carveout and lists it among the standard carveouts that should all be present.